# Decision guide: locate the stage at which a self-hosted deployment fails

In a Claude Code self-hosted environment (public beta on Team and Enterprise plans), a runner on your infrastructure starts, appears in the environment, and picks up queued cloud sessions. The stage that breaks tells you what to check.

| What you observe | What to check |
|---|---|
| Runner exits with `cannot create or write to base directory` | Ownership of the `--base-dir` path (default `/workspace`), or switch to a writable path |
| `[runner:fatal]` says the base directory check timed out | Health of the NFS or CSI mount, which has hung; permissions are not the cause |
| Runner is missing from the environment | HTTPS access to `api.anthropic.com`, and whether the environment secret is current |
| Sessions remain queued | Whether every online runner is locked to a different owner |
| Sessions fail right after pickup | The error shown when the session is opened in claude.ai/code |

For a missing runner, search the log for `[runner:fatal]`, which carries the rejection reason when authentication failed.

Queued sessions call for more replicas, or for waiting until a runner drains and restarts. Environments with on-demand runners are the exception, and there the orchestrator is what to inspect.

With failures after pickup, an error saying git couldn't authenticate points to the runner's git credentials.

The runner version changes one of these mappings. Before v2.1.225, the runner performed no base directory check at startup, so an unwritable directory showed up in the last row, as sessions failing after pickup. From v2.1.225 it stops the runner and belongs in the first row.